A developer adapting a social media workflow for a florist wonders why the designs aren't all requested at once. The answer appears in the worked example for the social-content-engine skill, part of Anthropic's small-business plugin. The example gives Canva's rate limit as 100 requests a minute, while its six-row batch needs roughly 90 API calls. Generation is paced one calendar row at a time, with a 30-second pause between rows.

Claude explains the pacing to the owner of the sample HVAC company, Okonkwo Mechanical, when it asks for approval:

```
Canva's limit is 100 requests a minute. Running one row at a time with a
30-second gap, this takes about 2 minutes. Proceed?
```

In practice, row 1 produces its three design options, the owner picks one, and Claude waits 30 seconds before starting row 2.